Diego maintains a calendar integration for a law office, and one attorney's Zoom link has stopped renewing itself even though everyone else's works. The Zoom plugin's authentication guide, in Anthropic's knowledge-work-plugins repository, explains what to look for. A refresh token is what an app trades for a new access token. When that refresh fails with the error `invalid_grant`, the refresh token has expired or been revoked, and the user needs to re-authorize. The guide catches this case and sends the user back into the OAuth flow:

```javascript
try {
  const newToken = await refreshToken(refreshToken);
} catch (error) {
  if (error.response?.data?.error === 'invalid_grant') {
    // Refresh token expired or revoked
    // User needs to re-authorize
    redirectToOAuth();
  }
}
```

If Diego finds `invalid_grant` in that response, the attorney has to grant permission on Zoom again.